The Wander.md plugin for Claude is made up of three parts, shown under "What's included" on its Claude marketplace listing. The first is named Wander and connects to mcp.wander.md. The other two are wander-notes, which works with a person's Wander notes, and wander-onboarding, which gets a person started on Wander.